**After an update call from our Rust service, a value that had been saved earlier came back empty. We pass optional fields with `.or_null()`. Related?**

It could well be. In the Anthropic Rust SDK (beta), `.or_null()` comes from `anthropic::OptionExt` and is called on an `Option` that you hand to a nullable field's setter. When the `Option` is `None`, the request carries an explicit `null` for that field, and sending `null` often clears a stored value.

If `None` in your code means "I have nothing to say about this field," switch to `.or_unset()` from the same import, which leaves the field out of the request. Keep `.or_null()` for the calls where you mean to send `null`.